Priya runs a two-person agency that builds websites for restaurants. She keeps a text file of steps for launching a site and pastes it into Claude Code each time. She wants those steps stored in the project in a form that Claude picks up at the right moment.

A Claude Code skill fits this need. A skill is a folder with a file named `SKILL.md` inside it, and that file holds three things: a name, a description, and the procedure itself. The description matters most for timing, because it is what triggers the skill. Priya creates a folder for her launch routine, writes a `SKILL.md` with a name, describes the work it applies to (preparing a restaurant site for launch), and moves her pasted steps in as the procedure.